Cache-cold cost readings are what a Claude model × effort walk produces when it prices each cell (one model at one effort setting). Cells cannot be counted on to share the prompt cache: the cache is per-model, and on the Messages API the top-level effort shapes the rendered prompt. Production cost will therefore come in below walk cost by the cache rate. The remedy is either to warm each cell or to annotate the readings.